**An unfamiliar group and role appear in settings**

While tidying up organization settings at a law firm on Claude Enterprise, Olivia finds a group and a custom role that nobody remembers creating. Both carry the same name, and she is tempted to edit them.

They come from delegated access to smart reports, which lets team leads run Claude usage reports without being admins. The first time a delegate is saved in **Manage access**, smart reports creates two things:

- a group named **Smart Reports delegates**
- a custom role named **Smart Reports delegates**, assigned to that group, with the **Smart Reports delegated admin** permission

Every person added as a delegate is placed in this group, and that membership is how they get permission to run reports. Anthropic recommends not editing these roles manually, so Olivia should leave them as they are.